**Q: What should I have ready if one of our entities is somewhere the entity-compliance skill has no reference data for?**

Prepare answers to four questions. When a jurisdiction is missing from its reference table, the entity-compliance skill in Anthropic's claude-for-legal corporate-legal plugin has Claude say so and then ask, for that entity in that jurisdiction:

1. What type of filing is required: annual report, franchise tax, confirmation statement, annual return, or something else?
2. When is it due: a fixed date like May 1, an anniversary month, or other?
3. What is the typical fee? An approximate figure is fine, and so is "unknown".
4. Who is your registered agent or local filing agent there?

The stated aim is to capture the requirements in the tracker file so the jurisdiction can be tracked going forward.